**Where do I tell Claude Managed Agents which model and tools to use? I keep looking for those settings on the session in the PHP SDK.**

They belong to the agent. In Managed Agents the agent is the reusable, versioned object that holds `model`, `system` (the system prompt) and `tools`, and you supply them when you create it:

```php
$agent = $client->beta->agents->create(
    name: 'Support Triage',
    model: 'claude-opus-5-6',
    system: 'You sort incoming bug reports by component.',
);
```

A `tools:` array goes on the same call. Sessions then refer to this agent through their `agent` argument, so you don't restate the configuration each time. One exception exists: a session can replace those values for itself alone by using the `agent_with_overrides` form of `agent`.